`streaming is required for operations that may take longer than 10 minutes` is a message generated inside the Anthropic Go SDK, before anything reaches the Claude API. The SDK estimates from `MaxTokens` how long a non-streaming Messages request could run, and when that estimate exceeds 10 minutes it returns this error and leaves the request unsent. The recommended remedy is to stream the response by calling `client.Messages.NewStreaming()`.